A wholesale coffee salesman named Tobias spends his days between cafés. He would like to handle his prospects and existing accounts by typing ordinary sentences to an AI assistant.

The Zoho Bigin connector, listed in the Claude marketplace as Bigin by Zoho CRM, is described as serving this need. According to its listing, the connector "enables users to manage their sales pipeline and customer relationships directly through AI." A sales pipeline is the set of deals in progress, and CRM stands for customer relationship management. The listing also says the connector can help with "Supporting day-to-day sales and CRM workflows through natural language", which means requests are made in everyday wording. Tobias would add the connector using the "Add to Claude" link on its marketplace page and then phrase his routine sales and customer requests in plain sentences.